Two engineers at a solar installation company are deciding how their quote-drafting assistant should get mid-task guidance from a second model. One wants to limit how often it asks, and the other wants to know where the guidance will show up.

Claude Platform has this feature, the advisor, on two surfaces. On the Messages API it is a server tool, `advisor_20260301`, and its output comes back in `advisor_tool_result` blocks. In Claude Managed Agents (beta) it is the `advisor` member of the agent's `multiagent` block:

```python
"advisor": {"type": "enabled", "model": "claude-opus-5-6"}
```

The Managed Agents member has no `max_uses`, `max_tokens`, or `caching` fields, so the first engineer cannot set a usage limit on it. For the second engineer, advice in Managed Agents arrives through thread events, specifically an `agent.thread_message_received` event on the session's primary thread. Code that looks for `advisor_tool_result` blocks will find none there.